**Do I have to apply for access to change Claude's effort level mid-conversation? I assumed it was gated.**

Not on the Claude API or Google Cloud Vertex AI. There, per-message `effort` is open to any organization that sends the beta header `mid-conversation-output-config-2026-07-01`.

You set it by putting `effort` in the `output_config` of a system message. The feature is in beta on five platforms: the Claude API, Claude Platform on AWS, Amazon Bedrock, Vertex AI and Microsoft Foundry. The statement about open access names only the Claude API and Vertex AI. Model coverage also varies by platform. For example, Claude Platform on AWS does not offer per-message `effort` on the Claude Mythos models.